**Q: We ran helper agents on Claude Fable 5.1 at higher effort to get decent code out of them. After upgrading to Claude Fable 5.2, could the cheapest setting be enough?**

It's worth testing. Effort determines how much the model thinks and how many tokens it uses, and the `low` level suits high-volume workloads such as intelligent, fast subagents. On coding evaluations, Claude Fable 5.2 at `low` does better than past models did at `low`. In Anthropic's testing, it scored close to what Claude Fable 5.1 reached at higher effort.

Check that result against your own evals before switching everything over. Claude Fable 5.2 is also more likely to stop early at lower effort levels, so add system prompt text telling each subagent to finish the whole task.